When Claude is controlling a desktop and an application doesn't respond to scrolling, the keyboard offers another route: keys such as Page Down can help move through the content. This workaround covers a reliability gap in the ordinary method, which moves up, down, left or right by a specified amount. That ordinary method is the computer use tool's scroll action.